**Q: My team signs in to AWS with SSO. Can I do that login inside a Claude Code cloud session so Claude can reach our account?**

No. Interactive authentication such as AWS SSO isn't supported in Claude Code cloud sessions. SSO depends on a browser-based login, and that login can't run in a cloud session. Interactive auth also doesn't carry over from your own machine, so having signed in locally doesn't make it available in the cloud. For services that accept an API key or token, an Anthropic-hosted environment offers network secrets: you add the key once and the agent proxy attaches it to requests for the hosts you list.